# Organization settings that affect Claude Fable 5.2

Claude Fable 5.2 (`claude-fable-5-2`) runs on six platforms: the Claude API, Microsoft Foundry, Claude Platform on AWS, Amazon Bedrock (`bedrock-runtime`), and Claude Models on Google Cloud in both its Anthropic managed and Google managed forms. The Claude API requires no access approval for it. Even so, how an organization is configured can block requests or rule out a feature.

## Data retention

Anthropic designates Claude Fable 5.2 and Claude Mythos 5.2 as Covered Models, and both require 30-day data retention. Claude Fable 5.1 and Claude Mythos 5.1 carry the same requirement. On the Claude API, a request fails if it comes from an organization or workspace that lacks 30-day retention.

This matters for legacy zero data retention arrangements, abbreviated Legacy ZDR. Neither 5.2 model is available under such an arrangement unless Anthropic expressly authorizes it. An organization in that position has two routes: contact its Anthropic account team, or configure retention for individual workspaces.

## Encryption keys

Customer-managed encryption keys (CMEK) affect a particular feature. In a CMEK organization, structured outputs are unavailable for Claude Fable 5.2 and Claude Mythos 5.2, as they are for Claude Fable 5.1. Structured outputs take two forms, and both are covered:

| Form | Request setting to remove |
|---|---|
| Strict tool use | `strict: true` |
| JSON outputs | `output_config.format` |

After those settings are removed, the application takes over the job and validates the model's output in its own code.